**One Python keyword that fails at run time and in type checks**

A model listing that worked before the upgrade to Claude API version `2026-10-21` can end in a `TypeError` afterwards. The cause is the `betas` argument, which neither `client.models.list()` nor `client.models.retrieve()` accepts in the new Python SDK. Code built on `anthropic.types.ModelListParams` is affected too, as that type has no `betas` key now. Route the call through `client.beta.models`.

```python
# Before
page = client.models.list(betas=[beta])

# After
page = client.beta.models.list(betas=[beta])
```